Signing out of a Model Context Protocol (MCP) server in Claude Code removes the server's stored tokens and, where the authorization server supports revocation, sends it a request to revoke them. One step stays with you: services that show which apps are connected to your account should have Claude Code removed there too. To trigger the sign-out, run `/mcp`, pick the server, and choose **Clear authentication**.